No restart of Claude is needed after a guardrail rule is changed, because the change takes effect immediately. This is how rules behave in Hookify, the Claude marketplace plugin for defining warnings and blocks against unwanted behaviors in simple markdown files. A user who adjusts a rule about debug code in production files, for example, has the adjusted rule in force at once.